Can Claude Opus 5.5 produce its output more quickly without a change of model? Claude Platform has an option for that need, and it comes with a cost condition: the quicker output is charged at premium pricing. A developer building, say, an interactive coding helper on this legacy Opus model has to weigh the speed against the added expense. The option is called fast mode.